**Q: I already have the ID of one self-hosted work item. How do I fetch it, and how do I change it, from Go?**

The Anthropic Go SDK has a method for each in its beta group `client.Beta.Environments.Work`. `Get` sends GET /v1/environments/{environment_id}/work/{work_id}, and `Update` sends POST to the same path. Both return `*anthropic.BetaSelfHostedWork` plus an `error`.

```go
// getParams is an anthropic.BetaEnvironmentWorkGetParams
work, err := client.Beta.Environments.Work.Get(ctx, workID, getParams)

// updateParams is an anthropic.BetaEnvironmentWorkUpdateParams
updated, err := client.Beta.Environments.Work.Update(ctx, workID, updateParams)
```

Pass the work ID as the string after `ctx`. The path includes {environment_id} too, but neither method takes the environment ID in that position.